**Adding a service account to a workspace**

When a service account needs membership in a workspace, the Claude API handles it with a POST to the workspace's service account collection. Only an OAuth access token scoped to `org:admin` authorizes the call; presenting an Admin API key instead is not accepted.

```
POST /v1/organizations/workspaces/{workspace_id}/service_accounts
```

The path contains the workspace ID but no service account ID. The endpoint is called Create Service Account Workspace Member.